The infringement-triage skill in Anthropic's claude-for-legal repository (ip-legal plugin) tells Claude not to draft an enforcement letter automatically from the triage. Its stated reason: "The decision to assert is the approver's, not the triage's." The skill does not draft the cease-and-desist, the takedown or the complaint. `/ip-legal:cease-desist` and `/ip-legal:takedown` are separate skills, gated by the approval chain in the practice profile.